**Our legal team is curious about Cyera's NDA setup. Is it right that Claude does a pre-review and a lawyer still sends the response?**

Yes. Cyera's legal team launched a plugin for Claude Cowork, Anthropic's agentic tool for non-technical knowledge work, and it had 20 playbooks on day one. When an inbound vendor NDA arrives, the plugin assesses it against Cyera's positions and checks whether the terms overstep or run too weak. It then drafts response bullets, which a lawyer reviews and sends. Anthropic's case study of the cybersecurity company describes this as a pre-review of inbound NDAs, and it matches the pattern across Cyera's workflows, where an agent does the first pass and a person reviews before anything ships.